An IT lead at a state transportation agency has blocked out an afternoon to give staff Claude access to the agency's CRM data. He plans to use the Salesforce plugin for Claude Desktop, which depends on Salesforce's hosted MCP server to reach records. His org, however, runs on Salesforce Government Cloud.

That detail changes his first step. For an org on Salesforce Government Cloud, the admin should confirm with Salesforce whether its hosted MCP servers are available in that environment, and should do so before starting the Claude Desktop setup. The check comes ahead of registering Claude Desktop as an agent in Salesforce, adding the plugin marketplace, or creating the managed MCP server entry. He contacts Salesforce with the question and moves the configuration work to after he has an answer.